A session may load `code.claude.com`, the Claude Code documentation, even when none of your Claude Tag bundles lists it. The same can hold for `GET` and `HEAD` over HTTPS to `claude.com/docs`, `claude.com/blog`, and `claude.com/resources/articles`, and for the Artifact host `*.frame.claudeusercontent.com`, where people outside your organization publish pages too. No credential is attached to such requests, and availability varies with the organization and the kind of session. These are among the Anthropic hosts allowed by default behind Claude Code's self-hosted Agent Proxy.